**How to drive Claude adoption through managers, following Canto's approach**

Canto, a maker of digital asset management software, spread Claude across its workforce through managers and shared wins. These steps come from CEO Wain Kellum's description in Anthropic's customer story on the company.

1. **Give everyone access, but expect little from access alone.** Canto made Claude available to the entire company. Kellum said it found that access has little impact on productivity until a person has enough experience with the tool to understand what's possible. Canto could have slow-rolled the process but wanted to get down the learning curve as quickly as possible.

2. **Create a regular place to learn.** Canto's People team launched a program called AI FYI. It pushed out weekly enablement, made space for live share-outs, and built a Slack community where team members post AI learnings, successes, and failures.

3. **Use routines managers already run.** Every manager was asked to include a touchpoint on Claude in weekly 1:1s, and AI goal setting was integrated into the twice-yearly performance cycle.

4. **Give managers a measure to coach with.** In engineering, Canto's early adopter, Kellum had seen a real disparity in tool use and output, with early adopters in some cases producing 3X as much. Engineering leaders rolled out an impact score metric for productivity, and managers used it to train and coach each team on skills and agents.

5. **Repeat the message from the top.** One of Kellum's key themes was "that everyone's job description has changed, and that if we didn't each evolve, we wouldn't be competitive in the workforce of the future."

6. **Find heavy users and publicize what works.** Kellum scheduled time with employees showing high usage, and together they tried to articulate the specific benefit of what had been built. Wins with a great ROI or a better outcome were showcased company-wide.